A team that wants minimal thinking from a Claude model might reach first for a switch that turns thinking off. That approach fails on Claude Mythos Preview, which always thinks and accepts no `"disabled"` thinking type through the Claude API. Two edits give the closest result. First, delete the `thinking` parameter from the request. Second, set `output_config.effort`, the field that holds the effort level, to a lower value than before. Effort is the control that remains available on Claude Mythos Preview once turning thinking off is ruled out.